A math-homework helper on Claude Haiku 5.5 branches a conversation to switch from hint-giving instructions to full solutions, and the branch's first request comes back as a 400.

The app calls `fork` on the SDK's message thread helper (message threads are a beta Messages API feature) and changes `system`. On Claude Fable 5.2, Claude Mythos 5.2, Claude Fable 5.1, Claude Mythos 5.1, Claude Opus 5.6, Claude Opus 5.5, Claude Sonnet 5.6, Claude Sonnet 5.5 and Claude Haiku 5.5, changing `system` or `tools` through a new or forked thread makes the conversation's existing `thinking` and `redacted_thinking` blocks invalid, and the create request can fail this way. A fork keeps those blocks. The fix is to take the helper's `params`, remove every such block from `messages`, and start a new thread from the result. Claude Haiku 5.5 then answers without that earlier reasoning.